Reliable predetermined paths and the ability to adapt to content analysis or dynamic conditions can exist in the same agent pipeline. The combination comes from mixing two mechanisms: conditional logic in software that reacts to task outcomes or changes in system state, and models that choose the control flow from intermediate results and context. Anthropic's "Building Effective AI Agents" guide calls these software-defined decision points and AI-driven routing, and describes both as options for sequential workflows.